**`force` on the `Artifact` tool (TypeScript Agent SDK)**

`force` is an optional Boolean in `ArtifactInput`, the input of the tool that publishes hosted artifact pages. It is a last-resort overwrite: it discards a newer version that another session published. Pass it only when the user explicitly asks to discard that version. The normal path after a conflict needs no `force`, because the failed publish returns the newer content. Claude merges its changes onto that content, or re-reads the artifact, and publishes again.

```json
{ "file_path": "plan.html", "url": "<existing artifact URL>", "force": true }
```

The tool is off by default in Agent SDK sessions, and API-key sessions cannot publish.